**Reply to a budget holder: "Do we have to pay more to be faster?"**

You asked whether speeding up our Claude API workload means a higher bill per task. The measured latency search we ran on our eval is built to answer that, and it does so with two results shown side by side.

The first result is the fastest eligible configuration (a model, effort level and thinking setting, plus the changes switched on with it) among those costing no more per task than today's setup. Read it as the gain available with no money added. The second result is the fastest of all eligible configurations, up to the cost limit per task that you approved. The difference between the two is what the extra dollars purchase.

You also asked whether the report might show one configuration in both places. It might, and the report says so outright when it happens. Had you set the cost limit at today's cost or lower, this would have been certain, since both results would then come from the same group of candidates.

Two more items accompany each result. One is its tied set, the configurations that tied with it. The other is a statement of whether it meets the latency target, which appears only where a target was given.

The report recommends one of the two results and states what would change that recommendation. The decision remains yours as the user who commissioned the search, and you are free to choose a configuration other than the recommended one.